Three inputs identify a private MCP server to an agent in the Claude Console: the tunnel it sits behind, a subdomain and a path. Someone following the quickstart for MCP tunnels (research preview on Claude Platform) chooses the tunnel they created, types `echo` for the **Subdomain** and types `mcp` for the **Path**. To reach those inputs, look for the **MCP servers** area of the agent being set up and click **MCP server**.